**Block's next phase for AI**

Block's next phase of AI work, as Head of AI Capabilities Bradley Axen described it to Anthropic in October 2026, is to bring the technology to customers through Block's products. He gave two examples: helping a small business handle the back-of-house operations it doesn't want to spend its time on, and helping a Cash App customer manage their finances. Axen also made a prediction: "Increasingly, I think our products will be built on demand with AI to solve specific problems."